Priyanka switches models with `/model` partway through a week of data-pipeline work. On one model Claude keeps a running checklist of steps; on another it has no tool for that, and she tracks the steps in a notebook.

Claude Code provides its task-tracking tools by default only on certain models. From v2.1.233 onward, setting `CLAUDE_CODE_ENABLE_TODO_TOOLS` to `1` provides them on every model. In `~/.claude/settings.json`, that looks like this:

```json
{
  "env": {
    "CLAUDE_CODE_ENABLE_TODO_TOOLS": "1"
  }
}
```

Which tools she receives is a separate choice, still made by `CLAUDE_CODE_ENABLE_TASKS`. Left alone, it gives the Task tools (`TaskCreate`, `TaskUpdate`, `TaskGet`, `TaskList`); set to `0`, it gives the legacy `TodoWrite` tool.